**When `content[0].text` stops working**

Parsing code that grabs the first item of a response and treats it as text fails against Claude Opus 5.6. Streaming code with the same assumption about its first block fails too. Position is unreliable since a `thinking` block may occupy the opening slot. Checking each block's `type` solves it, as this Python SDK example for the Messages API shows:

```python
client = anthropic.Anthropic()

response = client.messages.create(
    model="claude-opus-5-6",
    max_tokens=4096,
    messages=[{"role": "user", "content": "..."}],
)
texts = [b.text for b in response.content if b.type == "text"]
```